The advisor tool is a Claude API feature that launched in beta on April 9, 2026. It pairs two models: a faster executor model, which generates the bulk of the tokens, and a higher-intelligence advisor model, which supplies strategic guidance in the middle of generation. Long-horizon agentic workloads get close to the quality the advisor would reach working alone, while most token generation happens at executor-model rates. Requests include the beta header `advisor-tool-2026-03-01`.